**Q: What did Heidi's CEO mean by the "broken telephone problem" that Claude Code solved?**

In "The Claude Code guide for startups" (August 20, 2026), Dr. Thomas Kelly, co-founder and CEO of Heidi, used the phrase for how a new idea used to move through a team. The person with the idea told a PM (product manager), who told a designer, who told an engineer, and the essence of the idea got lost along the chain. What shipped often didn't resemble what the person had in mind, and it took weeks. "Claude Code collapses that chain," Kelly said. The person who understands the problem can ship a PR (pull request), bringing in designers and engineers for the parts where their expertise matters.